Chat history and uploaded skills went missing for some Windows users once the Microsoft 365 updates of September and October 2026 had been applied. The report described some users as affected, and Anthropic was working together with Microsoft on a solution. The product in which the problem showed up was the Claude add-in for Microsoft 365.